**Scheduled and Routines still visible after scheduled tasks are turned off**

A Claude Desktop user whose administrator has turned scheduled tasks off may still see Scheduled in Cowork and Routines in Code. Release v18.19841.1 (2026-12-01) kept both pages in place for as long as the person had tasks stored on that computer. Nothing on them executes, and all the person can do with a listed task is press Delete. This is how the app acts when the configuration key `scheduledTasksEnabled` has the value `false`.